**Q: I'm new to Anthropic's claude-for-legal plugins. If I run `/employment-legal:customize`, how will I know what I'm even able to change?**

After reading your config, Claude is instructed by the employment-legal `customize` skill to lay out a map of your practice profile, organized into groups, with a one-line summary of each current value. There are ten groups:

1. Company / who you are
2. Jurisdictional footprint
3. Risk posture
4. People
5. Hiring review
6. Termination review
7. Handbook
8. Investigation preferences
9. Workflow
10. Integrations

With the map in front of you, the skill has Claude ask: "What would you like to adjust? Pick a section, or describe the change in your own words."